Priya maintains an internal tool. She has a small script that rewrites Claude's shell commands to add an access token to the request header, so nobody has to paste credentials by hand. She lets Claude Code work through long tasks without approving each step and wants to know whether this setup will keep working.

Her script is a Claude Code hook, and her sessions run in auto mode, where a classifier reviews actions instead of her. With server-side classifier review, the server checks those actions as part of the session's model requests. From February 16, 2027, an action may not run if a hook adds a secret to it, whether in a flag, a header, or a URL. Priya's header injection is one of those cases, so she should plan for it. `/status` tells her whether `Auto mode server` is `Enabled` for her session.